A rider scans an e-bike's code in a bike-share chat, and the app needs the battery level fetched on that very turn. Claude Fable 5.2 returns a 400 error for forced `tool_choice`, and rewriting the system prompt would invalidate earlier `thinking` blocks.

A mid-conversation system message fits, on platforms that support it. The app appends a `role: "system"` message after the newest `user` turn. The text names the tool, says the call is required for this turn, and tells Claude to open its response with it:

```python
messages.append({
    "role": "system",
    "content": "Calling get_battery is required for this turn. Open your response with that call.",
})
```

`tool_choice` stays at `auto`. Because no earlier turn is touched, prompt cache hits and thinking blocks from the conversation so far stay valid.